**Does filtering search results trade accuracy for fewer tokens?**

*I'm wary of anything that trims what the model sees. If the Claude API's web tools filter results, I'd expect lower token use but worse answers. Right?*

The feature improves both accuracy and token efficiency. It is called dynamic filtering, and it belongs to the web search and web fetch tools from `web_search_20260209` and `web_fetch_20260209` onward. Claude writes and runs code that filters the search results first, so unfiltered results never reach the context window, the text that the model works from. Check your model before counting on it: dynamic filtering is for Claude 4.6 and later models, including Fable and Mythos.